**Could I estimate reasoning spend by running a word count on the thinking blocks my agent receives?**

That won't give you the cost. With `thinking={"type": "adaptive", "display": "summarized"}`, the text in a Claude API thinking block is a summary, and the summary doesn't reveal how many tokens the thinking consumed. The real figures are in each response's `usage`: `output_tokens` for the output total, and `output_tokens_details.thinking_tokens` for the thinking part (Python SDK names).

Measure per turn, not per request. An agent turn often spans several requests: a question that triggers two tool calls one after the other takes three requests. Sum the output tokens and the thinking tokens over every request in the turn to see what that question cost.